The egress policy of the Claude Enterprise MCP tunnel Helm chart limits outbound connections from the tunnel pods once `networkPolicy.egress.enabled` is `true`. It takes effect only where the network plugin enforces NetworkPolicy. With `networkPolicy.egress.mcpServers` empty, as in this sample, all pods in the release's namespace are allowed. The first entry ends that default, and each MCP server that you route to must then be listed, including the ones in that namespace.

```yaml
networkPolicy:
  egress:
    enabled: true
```